**Current Sprint Focus heading in Anthropic's sample CLAUDE.md**

"Current Sprint Focus" closes the sample project-level CLAUDE.md, a Markdown file of project instructions, in Anthropic's guide "Scaling agentic coding across your organization". It states what the team is building now, which qualities it is prioritizing, and what testing a given kind of logic needs. The guide's sample cloud task scheduler fills it in this way:

```markdown
## Current Sprint Focus
- Implementing distributed task execution
- Focus on fault-tolerance and recovery patterns
- All scheduling logic requires unit tests + integration tests
```